**My vault credential points at our MCP host's base address and the agent uses a longer path on the same host. Could that be why authentication fails?**

Yes, a different path prevents a match. Claude Managed Agents (beta) needs the credential's `mcp_server_url` to refer to the same server as the agent's `mcp_servers[].url`. Before comparing, it normalizes both URLs: the scheme and host are lowercased, and default ports and trailing slashes are stripped. Differences in host casing, an explicit default port or a trailing slash are therefore harmless. A different path, a different subdomain or a non-default port is not. Whenever a declared server's calls fail to authenticate, compare those two values, and in your case make the paths agree.